Does adding session transcripts to an existing Compliance API integration mean issuing fresh credentials? It does not. Whatever lets a Claude Enterprise organization read chats, files and projects through the API also lets it list sessions and fetch their transcripts, so keys, scopes, settings and clients all stay as they are. The shared requirement is a Compliance Access Key that has been given the scope named `read:compliance_user_data`.